# Troubleshooting: Google Cloud bucket registration fails

**Applies to:** customer-owned storage for Enterprise Frontier Safeguards (beta), when you register a Google Cloud Storage bucket through the Admin API. Registering creates an External Storage, meaning Anthropic's record of the bucket.

Begin with `error.details.error_code` in the failed response, then match it below.

**`unsupported_region`.** You can fix this yourself. Set `provider_config.region` to `us-east5` or to another region that **Connect storage** lists in the Claude Console. The value must be a single region, which rules out dual-regions and multi-regions.

**`storage_already_registered`.** Your organization has a record for this bucket from an earlier registration. Call `GET /v1/organizations/external_storage`, find the bucket's External Storage, and continue with its `id`.

**`provider_not_allowed`.** Customer-owned storage on Google Cloud Storage isn't available for your organization. Take this to your Anthropic account team.

**`grant_required`.** Anthropic hasn't approved your organization to use customer-owned storage.

**`organization_not_eligible`.** Anthropic doesn't offer customer-owned storage to your organization. Read the `message`, which either gives the reason or asks you to contact your Anthropic account team.

## Check the project field too

Anthropic refuses a project ID in `provider_config.project_number`. The field takes the Google Cloud project's number as a string, such as `"123456789012"`, alongside `type` set to `gcp`.

## Registration succeeded, but with a wrong value

Suppose the request went through with a mistyped bucket name or a region you no longer want. As long as no workspace uses the bucket, delete the External Storage and register again with the corrected `provider_config`.